**Why the admin console alone isn't enough**

In the claude.ai admin console, Ingrid had already turned on the requirement that sessions load her organization's settings before starting. During a network hiccup, a fresh session on the company's own servers started anyway, without those settings.

Her team runs Claude Code self-hosted environments (public beta on Team and Enterprise plans), where a runner executes cloud sessions. A new session has no cached copy of server-managed settings, so `forceRemoteSettingsRefresh` set only in the console hasn't reached it yet. If its fetch fails, it runs without those settings until a later fetch succeeds.

Ingrid should also set the key in the runner image's `managed-settings.json`:

```json
{
  "forceRemoteSettingsRefresh": true
}
```

The exception is an environment that an Owner routes Claude Tag channels to. The key stays out of those runners, because channel sessions fail to start with it.